Visiting each laptop with a small scraping script is how a developer at an architecture studio gathers the conversations that designers hold with Claude on their own machines. The script breaks often, and reviewers still lack a complete record.

For a Claude Enterprise organization, the Compliance API replaces the scraper with its local session endpoints:

```
/v1/compliance/apps/sessions/local
```

A session is one conversation with Claude, and a local session is one that ran on a user's machine. The endpoints list those sessions and return their transcripts to a Compliance Access Key with the `read:compliance_user_data` scope.

Two limits shape the studio's new tool. The endpoints are read-only, so the tool cannot change a session through them. The local list also has no user filter, so the tool cannot ask for one designer's sessions and lists organization-wide instead.